Now and then an agent may come across a skill kept deep inside one package of a repository, even though it was not discovered at startup. That can happen in Claude Managed Agents (beta) when the agent reads files beneath a subdirectory holding its own `.claude/skills`. The scan at session start does not reach such a location, and it also passes over a `skills/` folder that is not under `.claude`. For a GitHub repository mounted on a cloud sandbox session, discovery is limited to `.claude/skills` at the repository root.